The values `2026-10-21` and `efs-2026-10-01` identify the API version and the beta for every cURL call that sets up an Amazon S3 bucket as customer-owned storage in Enterprise Frontier Safeguards (beta). Each Admin API call also needs an `org:admin` access token, kept in the `ANTHROPIC_AUTH_TOKEN` variable. The version goes in `anthropic-version`, the beta goes in `anthropic-beta`, and the token goes in `authorization: Bearer`.

```bash
-H "authorization: Bearer $ANTHROPIC_AUTH_TOKEN" \
-H "anthropic-version: 2026-10-21" \
-H "anthropic-beta: efs-2026-10-01"
```